The "Get effective organization settings" endpoint of Anthropic's Compliance API (`GET /v1/compliance/organizations/{organization_id}/settings`) does not list every setting. It omits those that the organization's administrators cannot change, for example settings controlled by Anthropic policy or not available to the organization. Settings that report a compliance arrangement with Anthropic are the exception to this rule. Each of them states whether the arrangement is in place at the organization level, and a retention setting on an individual workspace is not reflected.